An IT administrator at a regional bank must decide which of the company's approved laptops and browsers are ready for a new Zoom-based tool, and he wants recorded results behind the rollout plan. Managed Device Certification, one of the scenarios in the probe-sdk skill of the partner-built Zoom plugin in Anthropic's knowledge-work-plugins repository, lays out a method.

Automated Zoom Probe SDK checks run across the approved browser/device matrix, which is the set of browser and device combinations the organization allows. Two outputs are persisted: the pass/fail score and the feature support profile. That certification output is then used to guide endpoint policy and rollout. With stored scores and feature profiles in hand, the administrator can base device rules and the deployment plan on how the combinations performed in the checks.